Two time windows help decide what a rep sees first in a weekly prep brief: 7 days for an expiring trial and 30 days for a renewal coming due. Detected churn risk signals belong in the same prominent spot at the top, as do open critical support tickets or unresolved escalations. Claude is instructed to flag all of these by the briefing guide of the weekly-prep-brief skill in the partner-built Common Room plugin.